Reusing a bare `{"type": "compact_20260112"}` edit on a Claude message thread (an append-only conversation) fails with a 400 error, and so does an edit that includes `instructions`. Choosing a token threshold through `trigger` is allowed. On the Claude API, Claude Platform on AWS, and Claude in Microsoft Foundry, the beta threshold compaction edit, which summarizes context automatically, works on threads only without `instructions` and with `pause_after_compaction` set to `true`.